**The simplest handle pattern in a Python MCP server**

The handle pattern in a Python MCP (Model Context Protocol) server needs only two `@mcp.tool()` functions. `create_event` makes the handle, an ID named `event_id`, and returns it to Claude. `add_room` takes the handle and uses it to find the event.

```python
import uuid

events = {}

@mcp.tool()
def create_event(name: str) -> dict:
    """Start planning an event. Returns an event_id."""
    event_id = str(uuid.uuid4())
    events[event_id] = {"name": name, "rooms": []}
    return {"event_id": event_id}

@mcp.tool()
def add_room(event_id: str, room_id: int) -> str:
    """Book a room for an event. Needs the event_id from create_event."""
    events[event_id]["rooms"].append(room_id)
    return f"Booked room {room_id}."
```

The `events` dictionary lives in memory, so a hosted server should use a shared database in its place.